Supervisors at a fish farm decide on an agent's waiting actions from a tablet. The tablet posts back to a Java service, whose developer is working out what that postback must contain to settle the right action.

A tool confirmation in Claude Managed Agents, the event that answers a paused tool call, carries two values: the ID of that call and the verdict. The ID comes from `id()` on the tool-use event, so the service hands it to the tablet and gets it back with the supervisor's choice. With the Anthropic Java SDK, where `allow` is that choice as a boolean:

```java
client.beta().sessions().events().send(session.id(), EventSendParams.builder()
    .addEvent(BetaManagedAgentsUserToolConfirmationEventParams.builder()
        .toolUseId(toolUseId)
        .result(allow
            ? BetaManagedAgentsUserToolConfirmationEventParams.Result.ALLOW
            : BetaManagedAgentsUserToolConfirmationEventParams.Result.DENY)
        .build())
    .build());
```

The built confirmation goes into `addEvent(...)` on `EventSendParams`, and `send` delivers it to the session identified by `session.id()`.